**Q: I assumed I could step through my dreams with `page=1`, `page=2` and so on. Is that how the Claude API's dreams list works?**

It isn't numbered paging. The beta List Dreams endpoint, `GET /v1/dreams`, uses a cursor: a string that the server hands you to mark the next page. Omit `page` on your first request. Each response carries a `next_page` value, and you send that value as the `page` query parameter to get the following page. When `next_page` comes back as `null`, you have reached the last page and can stop. Below, `NEXT_PAGE` holds the cursor from the previous response:

```bash
curl -G https://api.anthropic.com/v1/dreams \
    --data-urlencode "page=$NEXT_PAGE" \
    -H 'anthropic-version: 2026-10-21' \
    -H 'anthropic-beta: dreaming-2026-04-21' \
    -H "Authorization: Bearer $ANTHROPIC_API_KEY"
```